**Summarizing a chat that once fell back**

Suppose a job sends a stored conversation to the Claude API to get a summary. The job wants no retries on other models, so it omits `fallbacks`. One earlier assistant turn, though, contains a `fallback` block from a time when a model refused and another answered. The API won't accept that block on a request without the matching beta. The summary request has to use a `server-side-fallback` beta, such as `server-side-fallback-2026-07-01`, for the history to be accepted.